**Human control over a running agent**

An agent in a Claude Managed Agents session works on its own, yet a person at a shell can still intervene. The `ant` CLI provides the beta command `ant beta:sessions connect <session-id>` for this purpose. It first loads the session's transcript and then tracks the session live. From that view the operator can write to the agent, interrupt it, or rule on a tool call held for approval. These powers apply only while the session can still be acted on: a session that is `terminated` or archived opens read-only.

Approval is governed by the permission policy of the tool. A call waits for a human in two cases: when the policy is `always_ask`, and when the policy is `auto` and no determination was reached. In either case the input line is replaced by the question "Allow tool call?", and the operator selects "Yes", "No", or "No, and tell the agent why". Whichever is chosen, the CLI reports it to the session as a `user.tool_confirmation` event. The third choice differs from a plain refusal in that the operator types a reason, which travels in the `deny_message` field.

Interruption is a separate control. Approval answers one paused call, whereas Esc halts the agent while it is running by sending `user.interrupt`.

Leaving the view is different again. Ctrl+C, or Ctrl+D on an empty input line, detaches the terminal and nothing more. An operator who wants the agent stopped must press Esc, because after Ctrl+C the session continues unobserved. Little is lost by detaching, since running the command again brings back the entire history.